**Briefing: the Chattermill plugin in the Claude marketplace**

Chattermill is one of the plugins listed in the Claude marketplace, at claude.com/marketplace/plugins/chattermill. Its listing states the purpose in one line: "Connect your AI agent to Chattermill customer feedback." The plugin therefore links two things, an AI agent on one side and the customer feedback held in Chattermill on the other.

According to the listing, the plugin includes two components.

The first is the Chattermill MCP server. MCP stands for Model Context Protocol, and an MCP server is a means by which an AI agent connects to an outside service. Users sign in to this server with their Chattermill account.

The second is a skill named chattermill-best-practices. A skill is a package of guidance that an agent can draw on for a particular kind of work. The listing names three topics that this skill covers:

- discovery
- filters
- deep links back into the Chattermill app

A deep link is a link that opens a specific place inside an application rather than its front page. In the case of chattermill-best-practices, the links that the skill covers lead back into Chattermill itself.

A team considering the plugin should note that the sign-in uses a Chattermill account, and that both the MCP server and the chattermill-best-practices skill come as parts of the same Chattermill plugin.